Whether a Claude API request needs a beta header for summarizing history depends on the approach. Summarization that runs in the developer's own code needs none, and it needs no special parameter either. The two server-side kinds are in beta and each has a separate header. A request that carries `compact-2026-09-04` together with the top-level `compaction` parameter is using compaction on demand. Compaction at a token threshold relies on a different beta header.